Signing in to an OAuth server for the Model Context Protocol (MCP) doesn't require a Claude Code session with the `/mcp` panel open. Provided the server is already configured, both sign-in and credential cleanup can be done at a shell prompt. To clear what was stored for a server, use `claude mcp logout <name>`. To run the OAuth flow, use `claude mcp login <name>`, as in `claude mcp login sentry`.